Two teams at a camping-gear rental company want Claude to use the same equipment-inventory MCP server, which runs on an internal VM. One team builds with Managed Agents. The other writes a customer chat feature that calls the Messages API. Each wonders whether its approach is the unsupported one.

MCP tunnels on Claude Platform, available in research preview by requesting access, serve both. A server reached through a tunnel is called an upstream MCP server, and it can be attached to a Managed Agent or to the Messages API.

In a Docker Compose deployment, the server gets an entry under `routes` in the proxy config, a flat map from subdomain to upstream URL. For the sample MCP server, the entry `echo: http://hello-mcp:9000` yields the routed URL `https://echo.<your-tunnel-domain>/mcp`.